**Q: I've seen Python samples that use an `AgentDefinition` class for restricted subagents. What's the shape in the TypeScript Claude Agent SDK?**

A plain object does the job in TypeScript. Import `query` from `@anthropic-ai/claude-agent-sdk` and put an `agents` object in `options`, keyed by subagent name, with `description`, `prompt`, and `tools` for each entry:

```typescript
import { query } from "@anthropic-ai/claude-agent-sdk";

for await (const message of query({
  prompt: "Analyze the architecture of this codebase",
  options: {
    allowedTools: ["Read", "Grep", "Glob", "Agent"],
    agents: {
      "code-analyzer": {
        description: "Static code analysis and architecture review",
        prompt: "You are a code architecture analyst.",
        tools: ["Read", "Grep", "Glob"]
      }
    }
  }
})) {
  if ("result" in message) console.log(message.result);
}
```

The option is camel-cased `allowedTools`, where Python writes `allowed_tools`, and it includes `Agent`, the tool Claude uses to invoke subagents. With this `tools` list, `code-analyzer` can examine code but can't modify files or run commands.